**Calling Get project document metadata with curl**

Get project document metadata, a Claude API compliance endpoint, can be called with curl as shown below. The shell variable `$DOCUMENT_ID` supplies the project document's tagged ID in the URL. One header sets `anthropic-version` to `2026-10-21`, and the `Authorization` header passes the compliance API key, stored in `$ANTHROPIC_COMPLIANCE_API_KEY`, as a Bearer token.

```bash
curl https://api.anthropic.com/v1/compliance/apps/projects/documents/$DOCUMENT_ID/metadata \
    -H 'anthropic-version: 2026-10-21' \
    -H "Authorization: Bearer $ANTHROPIC_COMPLIANCE_API_KEY"
```